There are no tests in Anthropic's copilot-kit-ag-ui quickstart, and its guidance is to verify a change by running the app. Type checking is available for both workspaces through one script, `npm run typecheck`. To have the server deliver the front end itself, a developer needs a built `web/dist` folder and a server process that serves it when present. The folder is produced by `npm run build`, and the server that runs without watch is started by `npm start`:

```sh
npm run build
npm start
```